**Can I rush through the DPA part of the privacy-legal interview? I assume it's just background.**

It is more than background. Part 2 of the cold-start interview in the privacy-legal plugin, from Anthropic's claude-for-legal repository, takes 3-4 minutes and captures your negotiating positions for DPAs (data processing agreements). The `/dpa-review` skill redlines every inbound DPA against the standards, fallbacks and never-accepts recorded there. The skill's warning is direct: "Wrong positions here = wrong redlines every time."

The skill also observes that most privacy teams have DPA positions but rarely write them down, and it describes this part of the interview as where it "earns its keep."